A consultant named Marek is writing handover notes for a client whose Anthropic organization is managed in Terraform. He has one access role's ID and wonders what he can find out about that role from it.

Five read-only attributes come back from the `anthropic_beta_rbac_role` data source in the Anthropic Terraform provider (public beta), which reads one RBAC (role-based access control) Role by its `rbac_role_id`. `id` is the ID of the RBAC Role and `display_name` is its name. The `source` attribute tells whether the role is built-in or custom. `created_at` and `updated_at` are RFC 3339 datetime strings for the role's creation and last update. Marek can read these values but cannot set them:

```hcl
data "anthropic_beta_rbac_role" "client" {
  rbac_role_id = var.role_id
}

output "role_name" {
  value = data.anthropic_beta_rbac_role.client.display_name
}
```

In his notes he records `id` as the lasting reference, since Anthropic may change a built-in role's name.